**Questions developers ask about "allow" and "ask" in Claude Managed Agents**

*If I set a tool's `permission_policy` to `{"type": "auto"}`, will someone get to review its calls?*

Not reliably. With `auto`, the server evaluates each call, and a call it determines to be safe executes before any person has looked at it. Whatever that call changed may be impossible to undo. When human review has to come first, give that tool `always_ask`.

*How does an event show that `auto` let a built-in tool call through?*

The `agent.tool_use` event has `"allow"` in its top-level `evaluated_permission` field and carries this object:

```json
"evaluation": { "type": "auto", "evaluated_permission": { "type": "allow" } }
```

That combination means the server judged the call safe and the call ran.

*Does `auto` ever stop and wait for me?*

It does when the server cannot reach a determination and holds the call. The top-level value is then `"ask"`, with:

```json
"evaluation": { "type": "auto", "evaluated_permission": { "type": "ask", "reason_code": "indeterminate" } }
```

The call is paused for your approval, and you answer with a `user.tool_confirmation` event whose `result` is `"allow"` or `"deny"`. These pauses follow from the server's evaluation, so they are no substitute for a review step that must cover every call.

*My custom tool's event says `"allow"`, yet nothing happened. Why?*

Custom tools are executed by your application. On `agent.custom_tool_use`, `evaluated_permission: "allow"` tells you that the call is yours to run; it does not report a finished execution. Run the tool, then send the output back in a `user.custom_tool_result` event. Some `agent.custom_tool_use` events have no `evaluated_permission` field at all.